Processing a captured Zoom frame means knowing how large it is, how it is turned, and where its pixel data lives. In the Windows Meeting SDK, the size comes from `GetStreamWidth()` and `GetStreamHeight()`. The turn, which is 0, 90, 180 or 270 degrees, comes from `GetRotation()`. The Y, U and V planes each have a getter of their own. The Zoom plugin's raw video capture guide calls all of these methods on a `YUVRawDataI420*` named `data`.

```cpp
const char* yBuffer = data->GetYBuffer();  // Brightness
const char* uBuffer = data->GetUBuffer();  // Blue-difference
const char* vBuffer = data->GetVBuffer();  // Red-difference
```